# Worked example: keeping Claude Code out of a production config directory

A team stores live settings under `config/production/` and wants a guarantee that Claude Code will not edit or write files there. This is a hard rule, in the same family as rejecting bash commands that contain `rm -rf` or rejecting commits to main, and such rules are enforced with a `PreToolUse` hook: a command that can block a tool call before it executes.

The entry in `.claude/settings.json` points at a script in the project:

```json
{
  "hooks": {
    "PreToolUse": [
      {
        "matcher": "Edit|Write",
        "hooks": [
          {
            "type": "command",
            "command": "bash \"$CLAUDE_PROJECT_DIR/scripts/protect-prod.sh\""
          }
        ]
      }
    ]
  }
}
```

Building the path from the `CLAUDE_PROJECT_DIR` environment variable keeps the command working regardless of Claude's current working directory.

The tool name and input arrive on stdin as JSON, which the script reads with `jq`:

```bash
file=$(jq -r '.tool_input.file_path')
case "$file" in
  *config/production/*)
    echo "Writes to config/production are not allowed." >&2
    exit 2
    ;;
esac
exit 0
```

When Claude edits a file elsewhere, the script returns exit code 0 and the call proceeds normally. When the path falls inside the protected directory, exit code 2 blocks the action, and the stderr line is fed back to Claude so it learns the reason and can adjust. Returning any other code, such as 1, would only show you a non-blocking error and let the write continue.